**Q: We run calendars and invoices in GoHighLevel too. If I add the Lead Follow-Up plugin to Claude, am I stuck with lead messaging only?**

According to its listing in the Claude marketplace, you are not. MakeBox's Lead Follow-Up for GoHighLevel plugin is described as giving you all MakeBox tools for GoHighLevel, with lead follow-up being only one part. The listing puts the total at more than 700 actions. The areas it names are contacts, conversations, calendars, deals, workflows, invoices, emails and social posts, and it ends that list with "and more". Calendars and invoices, the two you mention, are both among the named areas.